A paid read of a dynamic workflow in Claude Managed Agents (beta) is worth offering in three situations, apart from preparing to tune a finished run. The workflow is the plan the agent wrote for a run, obtained only by asking the agent.

- Results differ from one run to the next.
- A phase is open but no thread is created.
- The run is the first since the agent's system prompt was changed.

Routine tasks don't call for it: following a run, reporting its result and reporting its cost are all done without the workflow.